Leon opens half-finished drafts early and doesn't want an agent showing up on them. He tried writing "don't start on my drafts" in his saved instructions and wonders whether that is the right place.

It isn't, because of the order in which PR Steward, the agent that works on GitHub pull requests, decides things. Two settings govern whether it starts, and both are checked before PR Steward reads any instructions:

- The option selected under **PR Steward** in **Settings > Code** on claude.ai: **Off**, **Only when tagged**, **Act on its own** or **Customize**
- The **Include your draft PRs** toggle

Leon should select **Customize** and turn off **Include your draft PRs**. Changing the option needs a connected GitHub account. **Customize** also makes PR Steward follow each repository's own setting for when to start, so it may start by itself where **Off** or **Only when tagged** previously held it back.